Reviewing every email Claude sends and every file it updates in Microsoft 365 depends on settings you should check in advance, before requesting the change. Each scheduled task carries its own approval mode, the connector has **Tool permissions**, and the message box may offer **Permission mode**. Searching and reading are treated differently: by default Claude does those with no prompt as soon as the Microsoft 365 connector is connected.